**Every call I make to `send_query()` in the Claude Cookbook's research agent seems to start over. Is it single-turn only? I assumed I'd have to paste the earlier answer into my next prompt.**

No pasting is needed. The Python module `research_agent/agent.py`, from the Claude Cookbook recipe on Claude Agent SDK research agents published September 12, 2025, supports multi-turn exchanges. Pass `continue_conversation=True` on the follow-up call and it reuses the same conversation:

```python
from research_agent.agent import send_query

result1 = await send_query("What is Anthropic? Only do one websearch and be concise")

result2 = await send_query(
    "What are some of their products?",
    continue_conversation=True,
)
```

The first call opens the conversation and the second carries it on, which is why the follow-up can say "their" without naming Anthropic again. The starting over that you noticed is the module resetting context for new conversations.